The metrics-review skill, part of Anthropic's product-management plugin in the GitHub repository anthropics/knowledge-work-plugins, recommends a product dashboard built in five tiers. The top row holds the North Star metric, the metric at the head of the hierarchy, with its trend line and target. The second row is a scorecard of L1 metrics, the health indicators such as acquisition and retention. Key funnels or conversion metrics fill the third row, and recent experiments and launches fill the fourth. At the bottom, or on drill-down, sit the L2 diagnostic metrics, segment breakdowns and detailed time series for investigation.